Two tools sit side by side in a parking-garage assistant. One extends a stay and has never received a bad argument. The other opens the barrier and once ran with no plate number at all. Both declare a schema, so the developer expected equal protection.

The difference is the helper that defined each tool for the tool runner, `client.beta.messages.toolRunner`, the beta loop in the Claude TypeScript SDK that calls a tool's `run` function. With `betaZodTool`, the runner checks the input against the Zod schema first and never calls `run` on input that fails. A `betaTool()` tool, described with JSON Schema, is not validated at runtime.

The barrier tool can keep `betaTool()` and validate its input inside `run`, or it can move to Zod:

```typescript
import { betaZodTool } from "@anthropic-ai/sdk/helpers/beta/zod";
import { z } from "zod";

const openBarrier = betaZodTool({
  name: "open_barrier",
  description: "Open the exit barrier for a vehicle",
  inputSchema: z.object({ plate: z.string() }),
  run: async ({ plate }) => `Barrier opened for ${plate}`,
});
```